A complete Java request for schema-shaped JSON from Claude has a model, a token limit, a user message and a class describing the answer. In the Claude Java SDK these go on `MessageCreateParams.builder()`, the class through `outputConfig()`. The class should be top-level or nested with `static`. The built `StructuredMessageCreateParams<ContactInfo>` goes to `client.messages().create(params)` on a client from `AnthropicOkHttpClient.fromEnv()`, and the reply is a `StructuredMessage<ContactInfo>`.

```java
static class ContactInfo {
    public String name;
    public boolean demo_requested;
}

void main() {
    AnthropicClient client = AnthropicOkHttpClient.fromEnv();
    StructuredMessageCreateParams<ContactInfo> params = MessageCreateParams.builder()
        .model(Model.CLAUDE_OPUS_5_6)
        .maxTokens(1024)
        .addUserMessage("Ana Ruiz would like a demo on Friday.")
        .outputConfig(ContactInfo.class)
        .build();
    StructuredMessage<ContactInfo> response = client.messages().create(params);
}
```